If one nudge doesn't get a response, keep nudging: that was the plan for a flower wholesaler's stock-matching agent on Claude Sonnet 5.5, which florists watch while it checks supplier lists.

The plan needs a ceiling. Claude Sonnet 5.5 can read frequent text after tool results as a prompt injection, and a reminder in this pattern sits right after the tool results. When the turn stays quiet, stop after two or three reminders.

On the Claude API, each reminder is a turn-scoped system message, a system entry with `"clear_at": "next_user_message"` that lasts until the next user message (beta `mid-conversation-system-clear-at-2026-08-21`). Anthropic's Python example enforces the cap inside the condition that sends it:

```python
MAX_REMINDERS = 3

if quiet_steps >= QUIET_LIMIT and reminders < MAX_REMINDERS:
    messages.append(
        {"role": "system", "content": REMINDER, "clear_at": "next_user_message"}
    )
    quiet_steps = 0
    reminders += 1
```